The setup screen of an off-the-shelf OAuth library asks for a private key file so that it can sign a proof of identity on each call. A developer of a sailing weather-briefing app is about to supply one for her Anthropic integration.

That mode doesn't fit Claude Platform OAuth (beta; behavior can change). Its client authentication is a variation of the `private_key_jwt` method from RFC 7523. The proof, a JWT called the client assertion, is issued and signed by her identity provider and not by the app. Her back end obtains the JWT from the provider and sends it as `client_assertion`. Its `iss` names the provider's issuer, and `auth.claude.com` verifies it against two things: the keys registered for that issuer, and the settings of her OAuth app.